**How to keep the employment-legal practice profile current**

The Employment Counsel Plugin (`employment-legal`), part of Anthropic's claude-for-legal repository on GitHub, keeps its configuration in a file called the practice profile:

```
~/.claude/plugins/config/claude-for-legal/employment-legal/CLAUDE.md
```

The file survives plugin updates. The plugin's README says that the profile is not static and gets better as the plugin is used.

**Step 1: Run setup.** The cold-start interview asks which states and countries the company has employees in, reads the handbook and three recent termination memos, and builds a jurisdiction-aware escalation table.

```
/employment-legal:cold-start-interview
```

**Step 2: Watch for notices about defaults.** When an output relied on a default that ought to be tuned, the skill that produced it says so.

**Step 3: Choose one of three ways to update the profile.**

1. Re-run setup.
2. Open the `CLAUDE.md` file at the path above and edit it directly.
3. Tell a skill to record a new position.

**Why the jurisdiction entries matter.** In the README's words, jurisdiction awareness is "the whole point" of the plugin. It illustrates this with final pay: in California it is due on the last day, and in New York it is due on the next regular payday. The plugin is built around the jurisdictional footprint that it learns at cold-start, meaning the states a company is in and what differs about each.

The README also notes that the skills intentionally do not store substantive legal rules such as final-pay timing. Each jurisdiction-specific rule is researched and cited at the time of review, so the session needs access to the research tools that the team relies on. Every output is a draft for attorney review and not a legal conclusion.